Claude Duet, Anthropic's proactive agent, has a task list showing what it has done and is doing. Each task has its own page, and the user can steer the agent mid-task. To carry context between tasks, Claude Duet keeps the conversation history and its memory until the user deletes their Claude Duet data, which can be done anytime from the app's settings. It also uses the memory from the user's Claude account, so details Claude remembered from earlier chats are visible.